**Fixing failed Claude Sonnet 5.5 requests that mix thinking and effort settings**

Claude Sonnet 5.5 accepts five effort levels (`low`, `medium`, `high`, `xhigh`, `max`) in `output_config.effort`, and the Claude API uses `high` when none is set. The levels are calibrated differently from Claude Sonnet 5's, so an inherited setting produces a different amount of thinking and needs a fresh effort sweep on your evals. Three problems come from how effort combines with thinking.

**A 400 error at `xhigh` or `max`.** Check for this combination:

```json
{
  "model": "claude-sonnet-5-5",
  "thinking": {"type": "between_tools"},
  "output_config": {"effort": "xhigh"}
}
```

The `between_tools` type makes Claude Sonnet 5.5 respond without thinking first, and it is the type to send for that purpose, not `"disabled"`. It works only at `low`, `medium` and `high`. Either lower the effort or use adaptive thinking, the default, at the top two levels.

**A 400 error after changing effort on one turn.** On supported platforms, a per-message `output_config` changes effort mid-conversation while preserving the prompt cache. That option is closed under `between_tools`: a per-message `output_config.effort` at a different level is rejected with a 400 error. Conversations that vary effort for each turn need adaptive thinking.

**Too little room for the reply.** Thinking on Claude Sonnet 5.5 counts toward `max_tokens` even when the thinking content isn't returned, so a limit sized for the visible reply alone can be too small. The field is `maxTokens` in Java and PHP and `MaxTokens` in C# and Go. For agentic coding, use the model's maximum of 128,000 and stream the response.